Aiko builds an iPhone app for a chain of bakeries. Each time Claude changes a screen, she builds the app herself, takes a screenshot and pastes it back into the conversation. She would like Claude to run the app and look at it directly.

Her administrator can set the boolean managed key `iosSimulatorEnabled` ("Allow the iOS Simulator") to `true` in Claude Desktop on 3P (third-party). Available since version 19.9903.0, it shows the iOS Simulator in Code, the app's coding surface. It needs macOS 15 or later with Xcode, so Aiko's Mac must have both.

Two consequences come with the setting. Claude's simulator tools build and run apps outside Code's sandbox. Screenshots and app debugging data go to the organization's model provider.